The synthesize-research skill in Anthropic's product-management plugin produces a structured synthesis with six named parts. It opens with Research Overview, covering methodology, research questions and timeframe. Key Findings follows, then User Segments / Personas, which applies if the research reveals distinct user segments. The document continues with Opportunity Areas and Recommendations and ends with Open Questions.